**Questions and answers: Claude across countries and languages**

**In how many countries did Claude Duet become available?**
More than 150. Claude Duet, Anthropic's app in which Claude acts as a proactive agent for work, reached that availability when it left research preview.

**Which plans were included, and was there a waitlist?**
Anthropic named four plans: Pro, Max, Ultra, and Team. There was no waitlist.

**What did Anthropic say about the EEA, the UK, and Switzerland?**
These were the places named as next. In Anthropic's words, "We're working to bring it to the EEA, the UK, and Switzerland next." EEA stands for European Economic Area.

**Can Claude help with a spoken conversation in another language?**
Yes. A product update titled "Talk instead of type with Claude in more apps and languages" lets users translate conversations out loud.

**What else does that voice update cover?**
It names two more abilities. Users can dictate in almost any app on their computer, and they can have Claude help them write.

**Is there an example of scientists in a particular city using Claude?**
One comes from Sydney, where scientists at the Garvan Institute of Medical Research are working with Claude. The Claude Resources page lists the story as "How AI is being used in medical research."

**What are the Garvan scientists trying to do?**
Their effort has two parts: to understand what causes disease, and to turn what they learn into new medicines.